Twelve runbooks sit in the repository of a parking-meter payments app, and the developer has been pasting all of them into the system prompt so that her agent can find the right one. In Claude Managed Agents (beta), repository skills handle this lookup. A skill is a directory containing a `SKILL.md` instruction file plus any supporting files, kept under the repository's root `.claude/skills` directory.

Once a session in a cloud sandbox mounts the repository through a `github_repository` resource, the agent receives three things for each discovered skill: its name, its description, and its path in the sandbox. When a task matches one, such as a request about refunds matching a `refund-audit` skill, the agent reads that skill's `SKILL.md`, including any scripts and resources it ships. This depends on the agent's `read` tool, which is enabled by default. Skills load without review, so the repository must be one she trusts.